# Design note: hosting Claude Code inside another application

This note records which changes in Claude Code 2.1.328 (November 19, 2026) affect a host, meaning an application that embeds Claude Code or drives it through `claude -p` or the Agent SDK.

**Deferred tool calls.** A hook can defer a tool call, and `claude -p --resume` or `--continue` can later run it. The release added `CLAUDE_CODE_DISABLE_DEFERRED_TOOL_RESUME` so that a host can stop those two from running the deferred call. A host that does not want resumption to execute such a call should use this variable.

**Hook failures.** Where a host's check is an `mcp_tool` hook, `"onFailure": "block"` became available for it, matching command and HTTP hooks. The action is blocked when the hook's call fails.

**Policy.** Embedding apps gained the ability to switch on the policy plugin's `allowManagedModsOnly` option. An admin's managed settings still win, so the host cannot treat its choice as final.

**Closing with a question open.** Agent SDK and Claude Desktop sessions were changed to end the turn when closed while a question is open, where earlier they continued without an answer. This holds for sessions on third-party providers, or with telemetry or feature flags off.

**Nested subagents.** With `CLAUDE_CODE_FORK_SUBAGENT=0` set, subagents in `claude -p`, the Agent SDK, desktop and VS Code were changed to wait for their own subagents by default. Under that setting, `claude -p` gives a background subagent and everything it waits for one shared 10-minute wait. Hosts that expect longer chains should raise `CLAUDE_CODE_PRINT_BG_WAIT_CEILING_MS`.